William Hu's Claude Platform guide "Building always-on agents," dated November 13, 2026, describes five primitives that surround an always-on agent: an event inbox, timers, memory, permissions and an outbox. According to the guide, these primitives form a cycle. A run, which is one period of the agent's work, can set a timer that wakes the agent again later. When the user replies to a message, their answer comes back as an event in the inbox, the durable list that holds events ready to start a run.